`/sql-security` is the command in the Opsera DevSecOps plugin that detects SQL injection risks and exposure of PII (personally identifiable information):

```
/sql-security
```

Per the plugin's listing in the Claude plugin marketplace, the SQL security tool also discovers privilege escalation risks, and it offers AI-powered auto-fix suggestions.